**Q: When a new model comes out with higher public scores, that means it's better for my research too, right?**

Not necessarily. Claude Academy's AI Fluency for Scientists (beta) course holds that new models come out often and their public scores say little about your own work. Its section "Set benchmarks for the progress that matters to you" gives you a repeatable way to measure whether AI is getting better at the tasks you care about, and to decide in advance what you will do when it is. You finish with your own benchmark, which lets you tell in minutes whether a new model is better at your work.